Choosing from whichever typed names an installed SDK release happens to include can leave a Go project on a previous-generation Claude model. The cause is timing: the `anthropic.ModelClaude*` constants in the Claude API Go SDK lag behind model launches. The dependable approach is to decide on the model first and then write its id as a string, for example `Model: "claude-fable-5-2"`, since string ids are accepted for all Claude models regardless of SDK version.